**Comparison: Who Reviews Whom in the Anthropic BDR Team's Claude Workflows**

John Albert, a business development rep (BDR) at Anthropic, described his team's Claude workflows in August 2026. Four of them divide the work of checking and correcting in different ways.

| Workflow | What Claude produces | What the person does |
|---|---|---|
| Sales knowledge base | Flags on potentially stale information | Validates the flags |
| Pipeline scanner skill | Proposed Salesforce updates with evidence | Approves, edits, or rejects |
| Overnight prospecting skill | Research across the rep's book of accounts | Gives feedback on results |
| Call coach skill | A scorecard for each discovery call | Receives feedback to act on |

The knowledge base holds the sales inbox's most common questions and the team's best answers. Claude reads it before drafting replies, helped Albert create it, and in this setup keeps checking it continuously.

The pipeline scanner compares internal guidance on opportunity stages with what is happening in Gmail and Gong. It waits for approval on each proposed update. When a rep edits or rejects one, the skill records the reason so the mistake isn't repeated.

Feedback from each BDR flows back into the prospecting skill, which Albert says makes the workflow increasingly useful over time. A small memory file and ledger kept by the skill prevent repetitive or duplicative work.

With the call coach, the direction reverses and the call is what gets graded. The skill evaluates Gong transcripts against the team's discovery call playbook. It returns the top three things done well, the top three areas to improve, an explicit pass or fail score on the team's criteria, and a single highest-leverage thing to practice next.